Wedding-venue listings live in a Ruby booking app, while the vendors' brochure pages come from an older PHP plugin. One developer maintains both and wants each to draft descriptions with Claude, billed through the company's Google Cloud account.

Claude Models on Google Cloud (Anthropic managed) offers the Claude API through a Google Cloud project, and its beta SDK client is available in both languages. Each install command names two packages.

Ruby:

```bash
gem install anthropic googleauth
```

PHP:

```bash
composer require anthropic-ai/sdk google/auth
```

In Ruby the client class is `Anthropic::GoogleCloudClient`. In PHP it is `Anthropic\GoogleCloud\Client`. The second package is spelled `googleauth` as a gem and `google/auth` in Composer. Either client resolves the developer's Google credentials and builds the base URL from the project, location, and workspace ID.